Take a team installing the MCP tunnel stack for Claude Enterprise with Helm on one cluster. The deployment can be given a token for setup and can reach `api.anthropic.com`, the certificate authority (CA) key may sit in the deployment, and no other cluster needs to share the CA. The team uses neither Kustomize nor `kubectl apply`. None of the reasons for bringing your own certificates applies here, so the team should use a setup token.